**I just give a topic like "adding fractions." How does the check-for-understanding skill find the actual standard?**

When the Learning Commons Knowledge Graph connector is available, the k12-check-for-understanding skill (anthropics/k12-teacher-skills) has Claude infer the standard's code from your topic and look it up with this call:

```
find_standard_statement(code="<code>", academicSubject="Mathematics")
```

The inferred code takes the place of `<code>`. Should that lookup come back empty, the skill has Claude try again using `keywords=[...]`, filled with the distinctive content words, so a missed code guess falls back to a keyword search for the math standard.